**`anthropic.baseUrl`, `anthropic.apiKey` and `anthropic.authToken` and their counterparts**

Each of these Anthropic Java SDK system properties has one matching environment variable and one matching builder method.

| System property | Environment variable | Builder method | Default |
| --- | --- | --- | --- |
| `anthropic.baseUrl` | `ANTHROPIC_BASE_URL` | `baseUrl()` | `"https://api.anthropic.com"` |
| `anthropic.apiKey` | `ANTHROPIC_API_KEY` | `apiKey()` | None |
| `anthropic.authToken` | `ANTHROPIC_AUTH_TOKEN` | `authToken()` | None |

The first row sets the base URL for Claude API requests, and it is the only one with a default. The remaining rows set the credential.